**Running the Claude Code subprocess under another OS account**

A Python Agent SDK app on a POSIX platform can have the Claude Code subprocess run as a different operating system account by naming that account in the `user` option of `ClaudeAgentOptions`, as in `ClaudeAgentOptions(user="builder")`. Several things don't follow the new account. Group membership carries over from the parent process, and so does the environment, which means `HOME` still holds the parent's value. The working directory is whatever the `cwd` option specifies.